**Q: I scheduled a compaction in the Python tool runner and it never happened. When does it get dropped?**

The Anthropic Python SDK tool runner (`compact-2026-09-04` beta) drops a compaction scheduled with `compact_before_next_turn()` in these cases:

- The run ends on a turn that was cut short while holding tool calls whose results were never sent, for example `stop_reason == "max_tokens"`. The runner skips it with a warning.
- With the resumption beta, the same applies to a turn whose last complete block is thinking, or a server tool's call or result.
- The run stops at `max_iterations`.
- You `break` out of the loop.

There's also a case where the request is made but the API returns no summary. Then the runner logs a warning and leaves the message history unchanged.